**Why pairing inputs and outputs by position fails**

Lining up the fifth result of a Claude Message Batch with the fifth submitted request can attach a summary to the wrong article. The Message Batches API makes no promise about ordering: a request named `my-second-request` can have its result listed ahead of `my-first-request`. Position is therefore unreliable, and each result should always be matched to its request through the unique identifier carried on both, the `custom_id` field.